**Briefing: Results Reported for Biomni**

*Subject:* Biomni, the biomedical research agent that Stanford researchers built on Claude. Every result below is as reported in Anthropic's customer case study, which does not name the Claude version used.

*Speed.* Biomni finished a wearable bioinformatics analysis in 35 minutes. Human experts needed 3 weeks for that analysis, and the case study describes the difference as 800x faster.

*Benchmarks.* Two levels of performance are claimed, on different tests. On the LAB-bench DbQA and SeqQA benchmarks, Biomni achieved human-level performance. On Humanity's Last Exam and on 8 biomedical tasks, it reached state-of-the-art performance.

*Experimental design.* Cloning experiments designed by Biomni went through blind testing. They were validated as equivalent to the work of an expert with 5+ years of experience.

*Hypothesis generation.* Biomni automates the joint analysis of large-scale scRNA-seq (single-cell RNA sequencing) and scATAC-seq (single-cell chromatin accessibility) data to produce novel hypotheses. One team discovered novel transcription factors regulating skeletal lineages, a finding that came out of Biomni's analysis of massive single-cell datasets.

*Reading the results together.* Each result has its own basis. The 800x figure compares elapsed time with that of human experts on a wearable analysis, and the cloning result compares quality with expert work under blind conditions. The benchmark results refer to named tests, while the transcription factor finding is one team's research outcome.